# Design note: the Google permissions behind Claude for Google Workspace

Claude for Google Workspace, the beta sidebar extension for Docs, Sheets, and Slides, is designed to see and work on only the file it is opened in, plus any connectors you turn on. Its permissions reflect that scope.

**The two required permissions**

| Wording Google shows | Purpose |
|---|---|
| "Display and run third-party web content in prompts and sidebars inside Google applications" | Shows the Claude sidebar |
| "View and manage documents, spreadsheets, or presentations that this application has been installed in" | Lets Claude read and edit the one file you opened it in |

The extension requests no access to Gmail, Calendar, contacts, or other kinds of files in Drive, and it does not ask to make network requests from your file.

**Two feature permissions**

Google may also ask for permissions tied to two features, even if you don't have those features:

- *Native Google charts in Slides*: read, change and delete any spreadsheet you can open, and create new ones.
- *Auto-open in Docs and Sheets*: create triggers, which run code without you starting it.

The first of these is the exception to the single-file design. Google enforces the one-file limit unless you or your admin grants the Sheets permission for native charts. Once it is granted, the wider spreadsheet access applies from all three apps. Treat any permission granted in one app as granted in all three. Claude still can't open, create, or copy other kinds of Drive files, or export the file as a PDF or download.

**The review screen**

Google may show these permissions for review before Claude opens, and cancelling leaves Claude closed. When an admin installed Claude for you and has already granted them, you shouldn't see the screen.